I'm gluing strings together to tell Claude its tool arguments were unusable, and the quotes keep breaking my payload. What's the proper format?

Let a JSON library build it; string concatenation leaves quotes in the bad input unescaped. This applies when a tool with `eager_input_streaming: true` yields input that fails validation and you still hold the `tool_use` block, as in a manual loop after `finalMessage()` or `get_final_message()`, or with raw SSE. Skip running the tool and send the raw text back to the Claude API as an error result, so Claude can retry:

```json
{
  "type": "tool_result",
  "tool_use_id": "toolu_01...",
  "is_error": true,
  "content": "{\"INVALID_JSON\": \"<the unparseable input you received>\"}"
}
```

If the SDK raised before the block completed, no `tool_use_id` exists to answer, so re-issue the request instead.